**Knowing what a setup command changed**

Rashid, a systems administrator, keeps a log of every file that a setup command touches on his workstation. He is about to connect Claude Code to a hosted docs search service and plans to compare folders before and after to find the change.

Claude Code reports the file itself. The service is an MCP (Model Context Protocol) server, which gives Claude Code extra tools, and Rashid registers it like this:

```bash
claude mcp add --transport http claude-code-docs https://code.claude.com/docs/mcp
```

The command prints a confirmation along these lines:

```text
Added HTTP MCP server claude-code-docs with URL: https://code.claude.com/docs/mcp to local config
```

A `File modified:` line follows and shows which configuration file was written, and that path goes in Rashid's log. The words `local config` mean the server is registered to him for the current project only.